A scuba school's booking system stores its document settings as a bare string, `"pdf"`, and the developer has to turn that string into something the Claude Messages API accepts for generating dive-log sheets. The feature involved is Agent Skills, and a pre-built Skill is requested as an object in the `container.skills` list.

The object carries three fields. `type` is `"anthropic"`, which marks the Skill as one that Anthropic manages. `skill_id` identifies the Skill. `version` says which version to use. The PowerPoint entry shows the pattern:

```python
{"type": "anthropic", "skill_id": "pptx", "version": "latest"}
```

A small Python helper can wrap the stored string the same way:

```python
def skill_entry(skill_id):
    return {"type": "anthropic", "skill_id": skill_id, "version": "latest"}

container = {"skills": [skill_entry("pdf")]}
```

The request must also enable the code execution tool in `tools`, because Skills depend on it.